A tool that sometimes runs for six minutes exceeds 325 seconds, and a tool that may pause for a person's consent needs approval. Either property, in a Python client for Claude Managed Agents with real users relying on it, means the simple streaming loop is the wrong base. Both properties together are not required, since each one alone settles the choice. The pattern to build from is the reference custom tool loop, which is async, keeps each call's state from the session's own events, and requires Python 3.11 or later with `anthropic` 2.19.0 or later.